Sofia's scheduled report job neatly logs "could not produce valid output" and then dies with an unhandled exception anyway. On another night it crashed without logging anything from her failure branches. She assumed one of those branches had a bug.

Both behaviors are expected from the Claude Agent SDK. A single-shot `query()` first yields an error result message, such as `error_max_structured_output_retries` from structured outputs (schema-validated JSON), and afterwards throws in TypeScript or raises in Python. Her message loop therefore belongs inside `try/catch` or `try/except`. When the failure was an error result, her `subtype` branches have already executed by the time the handler runs, which explains the first night. Connection or process failures yield no result message, so no branch runs and only the handler sees them, which fits the second. Sofia keeps both layers: branches in the loop and a handler around it.